To see Claude Code plugins in action, Anthropic suggested on October 9, 2025 that users try a multi-agent workflow it uses in developing Claude Code itself. The user starts by running `/plugin marketplace add anthropics/claude-code`, which adds the `anthropics/claude-code` marketplace, a curated collection of plugins. Running `/plugin install feature-dev` afterward installs the workflow, which is packaged as the feature-dev plugin.